**Q: I manage Claude for our company. Does our Claude in Chrome policy reach the Chrome tools inside the desktop app's Code tab? I'd heard those were handled separately.**

It does on current versions. Claude Code 2.1.321, released November 9, 2026, changed Claude in Chrome tools that are provided by an app running Claude Code so that they follow your organization's Claude in Chrome policy. The Claude desktop app's Code tab was the example named in the release, and the change covers other apps that run Claude Code and supply these tools as well.